A marketing operations lead set everything she could find to "Always allow": the organization-wide policy for her connector tools and the grant on every custom role. Her team still approves tools that write data each time they start a task in Claude Cowork, and she assumes something is broken.

Nothing is. Claude Cowork has its own organization setting, named Allow "Always allow" for connector tools, and it gates write-capable connector tools separately. The setting is off by default. On Claude Enterprise plans, custom role grants can't override it, so even with the tool policy and every role grant at "Always allow," members keep approving these tools per task in Cowork.

The fix is to turn on that Cowork organization setting. Editing roles on the Connectors tab again won't remove the per-task approvals.